**Q: Are there score patterns that should make me distrust my eval instead of the model? I run comparisons on the Claude API and never know when to suspect my own test code.**

Two patterns deserve that suspicion. The first is every system scoring roughly 0%. The second is an item on which a variant you know to be clearly weaker beats one you know to be clearly stronger. In both situations the likelier cause is a broken test case or a bug in the grader, the part that decides pass or fail. A truly impossible task and a real inversion in ability do happen, but less often. Inspect the case and the grading first, for instance by running the reference answer through the grader to see whether it passes.